# Where an agent's web_fetch URLs may come from: the `url_sources` tool-result blocks

The Anthropic Terraform provider, installed from the source address `anthropics/anthropic` and currently in public beta, manages an Anthropic organization and its Claude Managed Agents resources as code. One of its data sources, `anthropic_beta_agent`, retrieves a Managed Agents agent by `agent_id` and exposes the agent's configuration as read-only attributes.

Part of that configuration concerns the web_fetch tool. Under `tools.agent_toolset_20260401.configs.web_fetch`, the `url_sources` attribute describes which sources contribute URLs the tool may fetch. Two of its blocks deal with URLs found in the results of tools.

The first, `client_tool_results`, covers custom tools. It reports which custom tools' results contribute URLs that may be fetched. When it has not been set, its value is null, and a null value allows the results of every custom tool.

The second, `server_tool_results`, covers two specific tools, web_search and web_fetch. It reports which of those tools' results contribute fetchable URLs. It too is null when not set, and in that case both tools' results are allowed.

Although they govern different tools, the two blocks have an identical structure. Each has four read-only nested attributes: `all`, `except`, `none` and `only`. These four fall into two kinds. The `all` and `none` attributes have empty nested schemas with no fields inside them. The `except` and `only` attributes each carry a `tools` list, and they are the only two of the four that do.

Because the provider is beta pre-release software, Anthropic notes that there may be breaking changes that require updates to a configuration.